**Reading the Events column in the MCP Extension Support Matrix**

The Events extension of the Model Context Protocol (MCP), identified as `io.modelcontextprotocol/events`, delivers upstream events in three modes: poll, push and webhook. In the MCP Extension Support Matrix, its column uses two kinds of positive entry. A check means the client supports all three modes. An entry that names modes limits support to exactly those, so Claude Code's "Poll, push" excludes webhook, and ChatGPT's "Webhook" excludes poll and push.